# Questions about importing and signing in on Claude Desktop

**Why did the import from Claude (third-party) start my local MCP servers without asking?**
Device management turned your import on. Claude Desktop v2.42304.0 (2026-10-15) changed that case so that, after the import, Claude adds local MCP servers and starts the ones that were on with no confirmation. Earlier versions held each server until you confirmed its command and settings.

**What else arrives without a prompt?**
In that same managed case, Claude installs the desktop extensions and uploaded plugins that your organization allows. If the organization permits skill creation, Claude also uploads skills that grant tools or declare hooks. An organization under the HIPAA restriction receives none of these items, local MCP servers included.

**Do my scheduled tasks survive the import intact?**
Version 2.42304.0 improved the import so that copied scheduled tasks keep their files and folders. Two more improvements need both a management-enabled import and no HIPAA restriction: tasks keep tool approvals for unchanged local MCP servers, and Settings > Import offers your instructions for Claude and Cowork.

**Does "Sign in with Claude Console" still create an API key?**
Not in third-party (3P) deployments as of v3.1623.0 (2026-10-20). That release changed the option to keep your sign-in instead of creating a key in your organization.

**I updated, yet the app still uses the old key. Is that a fault?**
No. The app continues with a key created by an earlier version until you next sign in.